**Q: Model names, user simulator, parallelism: what does the workshop's tau2-bench sweep use?**

In the eval-audit-and-sweep skill from the Picking the Right Model workshop, models are addressed through LiteLLM in the form `anthropic/claude-<id>`. The user simulator stays the same in every cell, a cell being one combination of model, thinking and effort. Parallelism works at two levels. Inside tau2, each run uses a maximum concurrency of 10. Outside it, the sweep script launches all cells of all trials as parallel subprocesses. The two fixed flags are:

```
--user-llm anthropic/claude-haiku-4-5
--max-concurrency 10
```